**Confirming Claude's work in Slack without retracing it**

Walking through each step Claude took is a slow way to check a task that Claude has already closed on its own. A diff shows what changed, test output shows what passed, and a chart or a source link shows what a result rests on. Any of these lets you verify the outcome directly. To get them from Claude Tag, the way Claude works in Slack, ask Claude to attach proof whenever the task is one it closes itself.